A graduate student made a quiz app in Claude for a study group. Before paying for anything or handing over card details, he wants to find out whether hosting it online is worth the trouble.

Nimbus Land, the hosting plugin in the Claude marketplace, lets him test this first. Its listing says newcomers can create an account at the moment they connect the plugin to Claude. That account starts with a 14-day free trial that includes $10 CAD of usage, and no card is needed. The student can connect, sign up during that step, and deploy the quiz within those two limits: fourteen days and ten Canadian dollars of usage.